`sandbox_egress_restricted` is an error code that the Claude API's Create Service Account Workspace Member endpoint (`POST /v1/organizations/workspaces/{workspace_id}/service_accounts`) can return when a caller tries to add a service account to a workspace. It comes with HTTP status 403 and appears as the value of `error.details.error_code` in the response body. The endpoint can also return the general HTTP errors that any method of the API can return.